**If I can improve only one thing about my Managed Agents custom tool definitions this week, what should it be?**

Improve the descriptions. Extremely detailed descriptions are by far the most important factor in custom tool performance in Claude Managed Agents (beta). Aim for three to four sentences per tool, and more for a complex one. Cover what the tool does, when to use it and when not to, what each parameter means and how it affects behavior, and any important caveats or limitations.

A `db_query` description might read: "Runs a read-only query against the orders database. Use it for order history, and don't use it to change records. The `table` parameter selects which table is searched. Archived orders aren't included."